**Q: I assumed broker sign-in in Claude Desktop on 3P works with any identity provider and on all our machines, Linux included. We want it for Conditional Access. Am I right?**

Only about Conditional Access. Setting `inferenceIdpAuthFlow` (since version 2.7032.0) to `broker` in Claude Desktop on third-party (3P) can satisfy Conditional Access device policies and token-protection policies. It relies on Web Account Manager on Windows and Company Portal on macOS, though, and it does not work on Linux.

It is also limited to Microsoft Entra ID. In the `inferenceIdpOidc` object, which describes your identity provider, set `issuer` to `https://login.microsoftonline.com/{tenant-id}/v2.0`. Then add the redirect URIs that the broker flow requires to your Entra ID application registration.